**Annotated shell session: a homegrown certificate authority on Docker Compose**

Priya runs self-hosted Claude Managed Agents with Docker Compose and wants an agent to use a Model Context Protocol (MCP) server, a tool provider, whose certificate her company's own certificate authority signed. Her first attempt to save the agent returned status `400` with a message of the form `MCP server URL host "{host}" is not allowed`, which means the host is absent from the allowlist. She holds off on that fix, because the authority's certificate goes to the server before the host is allowed.

She checks `.env` first. Had `SSL_CERT_FILE` been set, she would add the certificate to the file it names and skip the mount. (On Kubernetes the equivalent is an existing `server.trustedCA.configMapName`, whose ConfigMap's `ca.pem` receives the certificate.) It is unset, so she saves the certificate as `ca.pem` beside `docker-compose.yml` and runs:

```bash
chmod go+r ca.pem
```

In `docker-compose.yml` she uncomments the mount to `/etc/cma-server/ca.pem`. Her `cma-server` service has a `volumes:` list of its own, so the mount goes there as well. One line joins `.env`:

```
SSL_CERT_FILE=/etc/cma-server/ca.pem
```

Her usual terminal exports proxy variables. She opens one with no `ANTHROPIC_`, `CMA_`, `SSL_CERT_`, or proxy variables set, uses the same `COMPOSE_FILE` value that started the stack (a stack started with `-f` options needs those options repeated), and runs:

```bash
docker compose up -d --force-recreate cma-server
```

Now the `400` gets its fix. She adds the exact hostname to `mcp.allowed_hostnames` in the settings file, appends the port because the host runs other services, applies the change, and saves the agent.